**Auto-refreshing OAuth or a fixed token: both fit in a Managed Agents vault**

One MCP server may call for OAuth, while another may accept a fixed bearer token. The Claude Managed Agents beta covers both situations with vaults, the resource in which Anthropic manages credentials on a developer's behalf. For the OAuth case, the vault holds an OAuth credential that is refreshed automatically. For the fixed-token case, it holds a static bearer token. Together these two forms make up the MCP credentials that vaults support.